A food-trend newsletter tool reads five restaurant menus on quiet weeks and hundreds before its annual report. Its builder wants the low-cost model doing that reading at either scale.

A Claude Managed Agents lead (beta) can hand out work in two ways: subagent threads, which each take one delegated piece, and workflow runs, which handle many pieces better. Each way has its own block inside `multiagent`, so configure both. Name the cheap worker in both `predefined_agents` lists and set `"inline_agents": {"type": "disabled"}` in both blocks. Reading then goes to the cheaper worker in threads and in runs.

```python
multiagent={"type": "multiagent_20261001",
            "subagents": {"type": "enabled", "predefined_agents": [worker.id, {"type": "self"}],
                          "inline_agents": {"type": "disabled"}},
            "workflows": {"type": "enabled", "predefined_agents": [worker.id],
                          "inline_agents": {"type": "disabled"}}}
```

In this Python SDK code, `worker` is an agent on `claude-haiku-5-5`, and its tokens are billed at its own model's rates.